A co-founder at a catering startup opens the page describing their new menu-costing agent. He asks how to run it so that it shows live activity.

He cannot run it, because `agent-overview.html` is not a script. In Anthropic's launch-your-agent skill it is a static spec-sheet page showing every Claude Managed Agents primitive in use: agent, rubric, tools, connections, memory, schedule, evals and next directions. Its stylesheet, `overview.css`, is copied alongside it once from `references/overview.css`, and the template is `references/overview-template.html`.

The skill has Claude Code write the HTML once after the interview. After launch and after each iteration, Claude Code edits the page in place, touching only the slots that change: the status pill, IDs, run-log rows and verdicts.

For live activity the co-founder should open the Console, where live observability stays.